CLAUDE.md files, which Claude Code includes as context in conversations, can exist at several scopes, and you can have more than one. The Project scope is shared between all engineers working on the project. The Local scope holds your personal notes and is not checked into git. The User scope is used across all of your projects.